A garden-design app has a coordinating agent that delegates plant selection to a botany specialist agent. The developer updates the specialist with better rules for shade plants, yet the coordinator's plans keep putting lavender under oak trees.

In Claude Managed Agents (beta), an agent named in another agent's `subagents.predefined_agents` or `workflows.predefined_agents` list remains at the version that was listed. Running `agents.update()` on the specialist created a new version of it, but that did not touch the coordinator's list.

A second update is needed, this time on the coordinator. Call `agents.update()` on the agent that holds the list and send the list again, with the specialist's entry naming either the new version or no version. That change gives the coordinator a new version as well, which new unpinned sessions use; existing sessions keep the version they began with.